Saying "change my escalation threshold to Y" or "update my playbook to prefer X" is enough to have the relevant skill write a change into the practice profile, the ai-governance-legal plugin's record of a team's positions. The usual cue for such a change is a skill output that feels off, which generally means a position needs tuning. Users learn this from the closing note "Your practice profile learns" in the cold-start-interview skill of anthropics/claude-for-legal.